Whenever a server misbehaves, Jamal, a site reliability engineer, selects the whole log file, copies it, and pastes it into Claude Code. Lately those sessions end in `Request too large`, which means the raw request body went over the API's 32MB limit. Large pasted content is one of the usual causes.

The better habit is to reference the file by path and leave its contents out of the prompt, for example:

```text
Look through logs/server.log and find what caused the restart.
```

Given a path, Claude can read the file in chunks, so the entire log doesn't arrive in the conversation as one paste. For the session that has already failed, he runs `/compact`, unless the message says `compacting cannot make it fit`, in which case he presses Esc twice or runs `/clear`.